A bakery chain has standardized on claude-sonnet-4-6, and a developer asks whether the same model can handle a periodic review of the ordering agent's notes.

It can. In Claude Managed Agents, that review is a dream (research preview, Claude API), which rebuilds a memory store from the existing store and past sessions. The model named in the dream's `model` parameter runs the dreaming pipeline, and only these qualify:

- Sonnet: `claude-sonnet-5-6`, `claude-sonnet-5-5`, `claude-sonnet-5`, `claude-sonnet-4-6`
- Opus: `claude-opus-5-6`, `claude-opus-5-5`, `claude-opus-5`, `claude-opus-4-8`, `claude-opus-4-7`
- Fable: `claude-fable-5-2`, `claude-fable-5-1`, `claude-fable-5`
- Haiku: `claude-haiku-5-5`

The developer passes `model="claude-sonnet-4-6"` to `client.beta.dreams.create` in the Python SDK. If the chain later changes its standard model, the new name has to be checked against these thirteen, since models outside the list are not supported for dreams.